# Stored and inherited settings in the Claude Tag beta API

Anthropic's beta API lets an organization read the Claude Tag settings of its Slack channels and Slack workspaces. Settings are held at several settings levels: a channel stores some, a workspace stores some, and the organization has Slack defaults. A read can show either what one level stores or what finally applies.

```
GET /v1/organizations/claude_tag/slack_channels/{id}
GET /v1/organizations/claude_tag/slack_workspaces/{id}
```

The default view is the stored one. Get Slack Channel fills `settings` with what the channel itself stores, and a null there means the setting is not set on the channel and is inherited. Get Slack Workspace treats a workspace the same way.

Sending `include_inherited=true` switches to the resolved view. For a channel, `settings` then holds what applies once the settings levels above it are taken into account. For a workspace, it holds what applies once the organization's Slack defaults are taken into account. If a settings level could not be read, the request fails with 503 rather than resolve against that level.

In both views, `sources` names the settings level each value comes from. A caller separates a channel's own value from an inherited one by its source, not by whether it is null.

List Slack Channels and List Slack Workspaces accept the same option. With `include_inherited=true`, the `settings` of every listed item holds what applies in it, under the same 503 rule. Paging adds one constraint: a `page` cursor resumes only a request with the same `include_inherited` value.